**I don't need to create the inventory file by hand before adding my first system with ai-inventory, right? Where does it end up?**

Right, no manual setup of that file is needed. The ai-inventory skill in the ai-governance-legal plugin of Anthropic's claude-for-legal repository keeps its EU AI Act inventory here:

```
~/.claude/plugins/config/claude-for-legal/ai-governance-legal/ai-systems.yaml
```

When the file doesn't exist, the skill has Claude create it with an empty `systems:` list at the time the first `add` runs. Every new system receives an ID in the form `sys-NNN`, where NNN is the next integer in the file, as in `sys-001` and `sys-002`.